A film-production company's developer is filing permission requests before safeguarding an internal script-breakdown tool. She wants to ask once for everything, including use of the studio's own encryption key.

Setting up Enterprise Frontier Safeguards (EFS), in beta on Claude Models on Google Cloud (Anthropic managed), has these prerequisites:

- The role `roles/claude.admin` on the Google Cloud project whose organization will use EFS.
- Access to EFS for the organization.
- Customer-managed keys turned on for the organization, needed only to use your own key.

Since she wants the studio's key, all three go on her request. A team that skips its own key leaves out the third item, and its workspace uses an Anthropic-managed key.

The second item needs care: getting access to EFS can change settings that can't be changed back, so she reviews those changes before the terms are accepted.